A freelance social media manager named Tomás looks after a dental clinic's online presence. The clinic posts short videos, pays for search and social ads, and keeps a local business profile. Before each monthly meeting he wonders whether one tool can read all of these channels.

The Windsor.ai Ads and Marketing Data plugin in the Claude marketplace names nine sources first in its listing: Instagram, Meta Ads (also called Facebook Ads), Google Ads, Google Analytics 4, YouTube, Search Console, TikTok, Google Business Profile and Facebook Pages. Data from all nine can be analyzed through Windsor.ai in Claude, Cowork and Claude Code.

For Tomás, TikTok and YouTube cover the videos, Google Ads and Meta Ads cover the paid campaigns, and Google Business Profile covers the local profile. He installs the plugin from https://claude.com/marketplace/plugins/windsor-ai and analyzes them there.